**Briefing: what lands in `paging-log.md` and who reads it**

`paging-log.md` is one of the repository log files in Anthropic's On-Call Kit (anthropics/oncall-kit). The kit's policy template, `ONCALL.md`, says that the paging ladder has more states than "paged" and "resolved", and each state gets a line in this file. Three of those states concern what happens after a page call is made.

*Page unconfirmed.* A success response from the page call does not settle the matter. If no incident shows in the pager within the team's window, for which the placeholder is 2 minutes, the page counts as failed and the fallback path follows. The log notes both.

*Ack-then-silence.* A person has acknowledged the page, then nothing happens for a set period while the page condition continues. The template suggests 30 minutes as a placeholder. Claude's permitted response is "one (and only one) in-thread nudge naming the still-firing signal". The policy adds that Claude must never re-page an acked incident on its own.

*Re-fire after ack.* This state differs from silence because the signal cleared before tripping again. The earlier ack belongs to the earlier firing, so the policy calls for a fresh paging decision and a new log entry.

One reader of the file is the morning sitrep, a situation report that is off by default and can be turned on for weekdays at a chosen time. It draws on `paging-log.md` together with `lessons.md` and the open incident records. When there is genuinely nothing to report, it posts nothing. The template separately sets a weekly handoff, with the team choosing the cadence (the example is Mondays 8am ET) and the channel where it is posted.